**Is a topic enough to get a plugin suggested, or do I need more?**

New to this. I gave our plugin `"relevance": { "topic": "design" }` in `marketplace.json` and figured Claude Code would work out the rest.

A topic alone won't trigger anything, because Claude Code suggests a plugin only if at least one signal is set. Signals go in the `signals` object inside `relevance`, which accepts five fields:

- `cwd`: glob patterns for the working directory
- `cli`: names of commands Claude has run
- `hosts`: hostnames from URLs in Bash commands
- `filesRead`: glob patterns for files Claude has read
- `manifestDeps`: dependencies in package manifests Claude has read

Add whichever fits your plugin.